A `401` or `403` from the Anthropic API is retried in Claude Code when a script provides the credential. Claude Code runs that script again, takes its new output, and re-sends the request, with its entire budget of automatic retries available. This holds for direct connections and for requests routed through an LLM gateway. The script in question is the `apiKeyHelper` script, and a failure of that script during the re-run produces "Your apiKeyHelper script is failing".